`/ip-legal:portfolio --audit` is Mode 5 of the portfolio skill in the ip-legal plugin of Anthropic's claude-for-legal repository. It is a broader health check that looks beyond the current month's deadlines. Six areas are covered: deadline hygiene, registration gaps, use in commerce (trademarks only), ownership hygiene, expiration horizon, and unwatched assets. The output carries the title "IP PORTFOLIO AUDIT" and ends with a prioritized list of recommended actions.

```
/ip-legal:portfolio --audit
```